The tres-asc845-swap-reprice-skill in the TRES Finance plugin for Claude Code sets a firm rule for its execution step: "Never run mutations without explicit user confirmation." A mutation here is a GraphQL call that changes ledger data. Only after the user confirms does Claude execute `setManualFiatValue` for each inflow subtransaction, meaning each leg of the swap on which an asset was received. The variables for those calls are taken from `reprice_mutations.json`, a file that the skill's orchestrator script, `orchestrate_reprice.py`, writes.